**Detecting edited conversations in a batch job**

A developer submits many multi-turn conversations through the Message Batches API and wants any item with altered history reported as a failure. The default won't do that. Without an explicit choice, `thinking` blocks that fail the history-editing check get dropped, and some models can let them pass instead, so the check marks nothing as `errored`. To have such items fail, each one needs the value `"error"` in `thinking.block_binding.prefix_mismatch_behavior`, a field enabled by the `thinking-binding-controls-2026-08-01` beta.